To set TLS for the database connection of a self-hosted Claude Managed Agents deployment, only one of two similarly named parameters satisfies the upgraded server's startup rules. The server comes up only when its connection strings express TLS through `sslmode` rather than `ssl`. No starting version is exempt from this requirement, so review the strings before each upgrade and replace the shorter name where it appears.